# Class reference: four imports for MCP servers and webhooks in Claude Managed Agents (Java SDK)

The Anthropic Java SDK reaches Claude Managed Agents through the beta namespace, `client.beta()`. Four classes used for MCP (Model Context Protocol) servers and for webhooks sit in three different packages.

| Class | Package | Builder methods used here |
|---|---|---|
| `BetaManagedAgentsUrlMcpServerParams` | `com.anthropic.models.beta.agents` | `name`, `url` |
| `BetaManagedAgentsMcpToolsetParams` | `com.anthropic.models.beta.agents` | `mcpServerName` |
| `UnwrapWebhookParams` | `com.anthropic.core` | `body`, `headers` |
| `Headers` | `com.anthropic.core.http` | `putAll` |

## The MCP pair

The first two classes share a package and are used together on `AgentCreateParams.builder()`. One call declares the server, and the other adds that server's toolset by repeating the same name:

```java
.addMcpServer(BetaManagedAgentsUrlMcpServerParams.builder()
    .name("github")
    .url("https://api.githubcopilot.com/mcp/")
    .build())
.addTool(BetaManagedAgentsMcpToolsetParams.builder()
    .mcpServerName("github")
    .build())
```

The string `"github"` appears twice on purpose: `mcpServerName` matches the `name` given in the declaration.

## The webhook pair

The other two classes come from the core packages and feed `client.beta().webhooks().unwrap(...)`. That method checks the signature and the timestamp of an incoming webhook, then returns the parsed event. When it cannot do so, it throws `AnthropicWebhookException`. A client created with `AnthropicOkHttpClient.fromEnv()` finds its signing secret in the `ANTHROPIC_WEBHOOK_SIGNING_KEY` environment variable.

```java
var webhookEvent = client.beta().webhooks().unwrap(UnwrapWebhookParams.builder()
    .body(rawBody)
    .headers(Headers.builder().putAll(requestHeaders).build())
    .build());
```

Here `requestHeaders` is a `Map<String, List<String>>` taken from the incoming request. `Headers.builder().putAll(...)` converts the map into the SDK's `Headers` object, which is the value handed to `.headers(...)`. The `rawBody` value is the request body as received, never a re-serialized copy.